**Q: Listing spend limit increase requests versus fetching a single one in Go: do both calls need a params struct?**

Only the list call does. In the Anthropic Go SDK (anthropic-sdk-go), `client.Organization.SpendLimits.IncreaseRequests.List` takes a context and `anthropic.OrganizationSpendLimitIncreaseRequestListParams`, calls GET /v1/organizations/spend_limit_increase_requests, and returns a `*pagination.PageCursor[anthropic.SpendLimitIncreaseRequest]`. Fetching one request is simpler: `client.Organization.SpendLimits.IncreaseRequests.Get` takes just the context and the request's ID string, calls GET /v1/organizations/spend_limit_increase_requests/{spend_limit_increase_request_id}, and returns a single `*anthropic.SpendLimitIncreaseRequest`. Both methods also return an `error`.

```go
// query: anthropic.OrganizationSpendLimitIncreaseRequestListParams
page, err := client.Organization.SpendLimits.IncreaseRequests.List(ctx, query)
if err != nil {
	return err
}

req, err := client.Organization.SpendLimits.IncreaseRequests.Get(ctx, spendLimitIncreaseRequestID)
```